Code that calls Claude through the Converse API on Amazon Bedrock's bedrock-runtime cannot use the tool search tool, the feature that has Claude 4.5 and later models discover tool definitions and load them on demand. Bedrock-runtime does support the feature as stable, but through a different entry point. An application that needs on-demand tool discovery there sends its requests with the InvokeModel API.